"How many bugs did engineers fix this year?" an analyst typed into his company's report assistant, which is built on the Claude API. The reply discussed medical research. The annual report has one section on medical research and another on software engineering, and the tool had placed medical text in the prompt beside his question.

This symptom points to text chunking, the step of a RAG (Retrieval Augmented Generation) pipeline that splits a document into pieces, or chunks. When a document is chunked poorly, a question about software bugs might retrieve medical research simply because that section contains the word "bug" in a different context. Here the medical chunk called XDR-47 a "bug" not seen before. The remedy is for the tool's developer to choose a chunking strategy that suits the report. Splitting it by section, for instance, yields separate chunks for Medical Research and Software Engineering.